The brand protection manager at a shoe company wants to adjust the wording of a demand letter several times before any file exists. The cease-desist skill in Anthropic's ip-legal plugin (claude-for-legal repository) works in that order. It tells Claude to show the cease-and-desist draft in chat as plain text and to iterate there before writing the .docx to disk.

Under the chat preview the manager will see a closing note meant for reviewers. It says the text is a draft "for attorney review, not a letter ready to send," and that "A licensed attorney reviews, edits, and takes professional responsibility before sending." It ends with "Do not send this draft unreviewed." Claude appends this note to the in-chat preview only and strips it from the .docx.